You have a type that describes the JSON you want from Claude, and you need to know where it belongs in the request. The answer differs by Claude SDK. PHP code names the class in `outputConfig: ['format' => MyClass::class]`, and Java code calls `.outputConfig(MyClass.class)` on the builder. In C# the type is no parameter at all but the `T` of `Create<T>()`. TypeScript wraps a Zod schema as `output_config: { format: zodOutputFormat(Schema) }`. Go, where this is in beta, sets `OutputConfig.Format.Schema` to a pointer to a struct. All five placements request the same feature, structured outputs.